Org-configured model restrictions were added to four ways of choosing a model in Claude Code 2.1.187: the model picker, the `--model` flag, the `/model` command and the `ANTHROPIC_MODEL` environment variable. When a user selects a model that the organization has restricted, Claude Code shows a message reading "restricted by your organization's settings".